`skipWebFetchPreflight` affects whether Code sessions in Claude Desktop on third-party (3P) need `api.anthropic.com` for Web Fetch. Claude Code performs a Web Fetch domain check that uses this host. When Code sessions can use Web Fetch and `skipWebFetchPreflight` is not `true`, the perimeter firewall must allow `api.anthropic.com` for that check. Other connections, such as the update feed or Claude API inference, can require the same host for their own reasons.